One gambling ad, two verdicts: APPROVE in California and BLOCK in New Jersey. That outcome appears in the Claude Cookbook guide "Content policy enforcement with Claude", whose policy and ads are synthetic. The extracted disclaimer, "Gamble Responsibly.", failed the `1-800-GAMBLER` regex in rule `5.1_nj_gambling_helpline`, a rule scoped to New Jersey and therefore out of scope for California. Claude wasn't called again between the two checks, because the same extracted fields were reused. The only input that differed was the `state` value (`"NJ"` or `"CA"`) in the placement context given to the rule engine's `evaluate` function.